variance-commentary is a skill in the Fund Admin plugin for Claude that writes flux commentary, meaning explanations of why financial lines changed. It covers every profit and loss (P&L) and balance-sheet line that is over threshold. The current figure is compared with the prior period and with budget, and the driver is explained from underlying activity. The skill is used for month-end close.